**Which agents do session overrides reach?**

Creating a Claude Managed Agents (beta) session with agent configuration overrides changes the agent that the session runs, plus any copies of that agent which take on work. Helpers named by agent ID do not receive the overrides. Copies become available when a `predefined_agents` list includes the entry `{"type": "self"}`. In this list, from a `multiagent_20261001` block (a type Amazon Bedrock does not offer), overrides reach the second entry only:

```json
"predefined_agents": ["agent_01J8XkN5uT3vHpLqRfWdY2", { "type": "self" }]
```